# Questions from a customer's cloud team about their own encryption key

A company that builds on Claude Platform can set up Enterprise Frontier Safeguards (EFS), currently in beta, so that one of its customers holds the storage bucket. These answers are for the customer's engineers, who have received key instructions from that company.

**Must we create a key because we hold the bucket?** No, the key is optional. It is also not the same key as the bucket's, and it covers only data written once it has taken effect.

**Who creates it, and who tells Anthropic?** You make a new key in your own account in AWS KMS, Google Cloud KMS or Azure Key Vault, then pass its details to the company. The company registers it, and Anthropic uses it to encrypt certain data at rest.

**Which parts of Anthropic's customer-managed key (CMEK) guide apply to us?** Follow the guide for your cloud, but leave out the parts headed "In Claude" and anything involving the Claude Console, because the company does those. Where the guide says to contact Anthropic, contact the company.

**We have our own Anthropic organization. Do we use its ID?** No. Enter the organization ID that the company supplied everywhere the guide asks for one.

**What changes on AWS KMS?** Leave the key unrestricted by workspace, and swap the key policy's `StringEquals` block for the one below, with the two IDs the company gave you:

```json
"StringEquals": {
  "kms:EncryptionContext:anthropic:org_uuid": ["<ORGANIZATION_UUID>"],
  "kms:EncryptionContext:anthropic:user_profile_id": ["<USER_PROFILE_ID>"]
}
```

Then return the key's ARN to the company.